`govtribe-capture-workflows` is one of the five skills in the GovTribe plugin for Claude, and it assesses government contracting opportunities and pursuit decisions. According to its description in the Claude marketplace, its uses include bid/no-bid recommendations, which advise whether to bid on an opportunity. The description also names eligibility and vehicle-access gates, opportunity fit, pipelines, incumbents and competitors among the things the skill is meant for.